To compare Claude Opus 4.8 with Claude Sonnet 5 for a fleet-dispatch tool, a developer sends both models the same driver-lookup function. His comparison sheet gives them one shared overhead figure, and he wants the right value for each.

The overhead is the tool use system prompt, which the Claude API includes automatically when `tools` is used. Its size depends on the model and on `tool_choice`, the parameter that can require a tool call. With at least one tool provided:

| Model | `auto` or `none` | `any` or `tool` |
| :-- | :-- | :-- |
| Claude Opus 4.8 | 290 tokens | 410 tokens |
| Claude Sonnet 5 | 354 tokens | 474 tokens |

Claude Sonnet 5 carries 64 more tokens under either setting. He adds these counts to each request's normal input and output tokens and applies each model's own price, since a token count alone does not settle which request costs less.